Bao's Java service sends long prompts to Claude and relies on caching. To investigate how the cache behaves, he has been saving consecutive requests to disk and comparing them by eye.

Cache diagnostics is the feature to look at, and it no longer requires a beta. Version 2.66.0 of the Anthropic Java SDK, released on 2026-09-28, made it generally available as `diagnostics` on both `MessageCreateParams`, the class for a request, and `Message`, the class for a response. Bao upgrades to 2.66.0 or later and finds the field on those two classes.

The release carried other additions that his team may use. It added the `between_tools` thinking type. Workspace rate limits gained `include_inherited` and `source`. The events list filter for Managed Agents gained typed event type values.